**Running tool calls during streaming in the Python SDK**

Running tool calls while a reply is still streaming became an optional behavior in the Anthropic Python SDK on 2026-09-28. That release also brought cache diagnostics to general availability, exposed on both `MessageCreateParams` and `Message` under the name `diagnostics`. A new thinking type called `between_tools` arrived with it. All three belong to version 1.9.0.